An analytics startup runs a chat assistant that freezes whenever it launches a slow warehouse query. The startup develops against the Claude API and plans a second deployment on Claude Models on Google Cloud (Anthropic managed), and it wants a model that works in both places.

Async tools in Claude Managed Agents, a beta feature, let the agent reply while the query runs. Both platforms support the same 14 models for it:

- Claude Fable 5.2, Fable 5.1, Fable 5
- Claude Mythos 5.2, Mythos 5.1, Mythos 5
- Claude Opus 5.6, Opus 5.5, Opus 5, Opus 4.8
- Claude Sonnet 5.6, Sonnet 5.5, Sonnet 5
- Claude Haiku 5.5

Any one of these is a valid pick for both deployments. The startup creates each session with `async_tools` set to `{"type": "enabled"}` and includes the `managed-agents-2026-04-01` beta header.